Ten days into a 30-day X campaign, a bookstore owner has spent $1,000 and wonders where the total will land. The `x-ads-budget-pacing` skill in the X Ads - Automations.app plugin on the Claude marketplace works from actual spend and elapsed eligible days. It projects base-case end spend with this formula:

```
average daily spend × remaining eligible days + to-date spend
```

If all 30 days are eligible, her average daily spend is $1,000 ÷ 10 = $100, and 20 eligible days remain. The projection is $100 × 20 + $1,000 = $3,000. The skill, one of the plugin's 12 read-only skills, also compares required daily spend with recent delivery, so she can see whether the ads have lately been spending at the needed rate.